"I chose the key option, so why would I install anything else?" asks a developer who builds loyalty reports for a car-wash chain. His SDK code already calls the Claude API with a key, and now he wants to try the terminal versions of the Agent Skills quickstart examples.

Picking an API key settles how he authenticates. It doesn't supply the program that those examples run. The CLI examples need `ant`, the Claude Platform CLI, so he has to install it even though he isn't signing in through it. On macOS, Linux or WSL:

```bash
curl -fsSL https://platform.claude.com/install/ant.sh | sh
export ANTHROPIC_API_KEY="sk-ant-..."
```

His existing key serves both tools. The `ant` CLI reads `ANTHROPIC_API_KEY` automatically, exactly as the SDK does, so he doesn't need `ant auth login`. The `export` line holds only for the current shell session.